**Does Anthropic vouch for the marketplaces that carry its extension?**

*I assumed that since the Claude Code extension is listed on the Visual Studio Marketplace and Open VSX, Anthropic must have vetted those stores or help run them. Is that how it works?*

No. Anthropic's part is submitting its extensions, such as the Claude Code extension for VS Code, for publication to two places: the Visual Studio Marketplace and the Open VSX Registry. The marketplaces themselves are third-party software. Anthropic does not endorse them, does not maintain them, and does not audit them, so finding the Claude Code extension in either one doesn't mean Anthropic has reviewed that marketplace.